An IT administrator, Fatima, supports developers who reach the internet through an authenticated proxy. She wants to hide credentials from the commands Claude Code runs, and she needs to know whether the proxy address and the Git options passed through the environment will survive.

They do. With `CLAUDE_CODE_SUBPROCESS_ENV_SCRUB=1`, Claude Code's subprocess environment scrub removes many credentials but leaves `HTTP_PROXY` and `HTTPS_PROXY` untouched, even when the URL carries a username and password. For sandboxed commands, the sandbox can set those two variables itself.

The Git variables `GIT_CONFIG_COUNT`, `GIT_CONFIG_KEY_<n>` and `GIT_CONFIG_VALUE_<n>` also pass through, whatever they hold.

For Fatima this cuts both ways. The proxy and Git settings remain available to subprocesses, and so does any proxy password or secret placed in those variables.